Creating diagrams, visualizing workflows and managing Spaces in Vani are the three purposes given for one entry in the Claude marketplace. A Space is the Vani workspace that a user builds up with content such as diagrams and Kanban boards. The plugin that connects Claude to Vani for this work is called Vani by Zoho, and its marketplace address is claude.com/marketplace/plugins/vani.